Several rounds of `tool_result` messages may pass on the Claude API before a `code_execution` block gets its own result block, because that result waits for the code to finish. The follow-up user message is identical to the one that unblocks a deferred server tool, containing the client results. The difference is that the `id` in the response's `container` field must be sent back as well. These rules apply to programmatic tool calling, in which running code invokes the client tools.